**I'm new to writing MCP clients in Python. A server I connect to wants my client to call Claude for it. What does the function that handles this look like?**

You need a sampling callback. In the Model Context Protocol (MCP), sampling is a server asking the client to call Claude on its behalf, and this async function handles those requests:

```python
async def sampling_callback(
    context: RequestContext, params: CreateMessageRequestParams
):
    # Call Claude using the Anthropic SDK
    text = await chat(params.messages)

    return CreateMessageResult(
        role="assistant",
        model=model,
        content=TextContent(type="text", text=text),
    )
```

The server's messages arrive in `params.messages`. Here `chat` stands for the code that calls Claude with them using the Anthropic SDK. The callback returns a `CreateMessageResult` with `role="assistant"`, the `model`, and the generated text in a `TextContent`. Pass the callback to `ClientSession` when you initialize the session.